Before a big refactor, Ben wants one launch command that gives him both deeper reasoning and Claude orchestrating the work.

```bash
claude --effort ultracode
```

This starts Claude Code with ultracode on, meaning Claude orchestrates dynamic workflows for substantive tasks, and also sets the effort level to `xhigh`. His teammate, who builds on the Agent SDK, gets the same pair of effects by passing `effortLevel: "ultracode"`, for example in an `applyFlagSettings()` request.

Both forms require Claude Code v2.1.203 or later. Before v2.1.203, `--effort ultracode` printed `Unknown --effort value 'ultracode'` and the session started at the default effort, so that message on Ben's older laptop means it needs an update. Ultracode is unavailable when workflows are turned off or the model doesn't support `xhigh`.